`query()` plus the built-in `WebSearch` tool is all that a minimal research agent needs in the Python Claude Agent SDK. The code iterates asynchronously over the messages and collects them:

```python
from claude_agent_sdk import ClaudeAgentOptions, query

messages = []
async for msg in query(
    prompt="Research the latest trends in AI agents and give me a brief summary.",
    options=ClaudeAgentOptions(model="claude-opus-5-5", allowed_tools=["WebSearch"], setting_sources=[]),
):
    messages.append(msg)
```

Running on `claude-opus-5-5`, the agent chooses when to search, what queries to run and how to synthesize the results.